Oleg maintains a triage agent for a software vendor. Last week's prompt change misrouted tickets and was reverted. He has now written a narrower rule and is looking for a way to overwrite the faulty prompt and switch it back on.

Managed Agents versions are immutable, so the fix becomes a new version, for example v3. Oleg creates it with the beta Python SDK, where `agent` holds the current agent object and `V3_SYSTEM` is his corrected system prompt:

```python
agent = client.beta.agents.update(AGENT_ID, version=agent.version, system=V3_SYSTEM)
```

The new version then goes through the same process as any other. He scores it against the labelled test set with sessions pinned to v3, compares the results with the version that production uses, and only then promotes it by changing the production pin through review. Callers passing the bare agent ID would start using v3 on their next session.